Two files land on a clinic fellow's desk in the same week: one client has just been served with an Illinois lawsuit, and another has lost a civil case and asks about appealing. The fellow looks at the Illinois placeholder bands file in the Claude for Law School Clinics plugin, `legal-clinic/references/plausibility-bands/IL.md`, which lists typical deadline ranges. Its hints for both are around a month, counted from different events. An answer to a complaint is suggested as typically about 30 days after service, citing 735 ILCS 5/2-602 with the note "confirm and cite". A civil notice of appeal is suggested as typically about 30 days after final judgment, citing Illinois Supreme Court Rule 303(a). Both figures are unverified `[FILL IN]` placeholders, and the supervisor still has to confirm them against those rules.